**Q: Normalization override vs. precedence override in Claude Security: what's the difference?**

Both are patterns that the Configuration Interaction Audit, stage 3 of the Claude Security plugin's attack-surface-analysis skill, tells Claude to check. They differ in what causes a value to be replaced. A normalization override is configuration-loading code in which one option's value rewrites another option's value; every later read of the rewritten option sees the overridden value, with nothing marking the change. A precedence override involves a single internal variable that can be written from two sources, where one source silently wins.